# Runbook for account staff: handling events after Claude API user profiles go live

This runbook is for staff at a platform that serves end customers, meaning customers who use Claude through the platform. Each end customer has a user profile, and the profile's ID lets Anthropic attribute Claude API traffic to that customer.

**An end customer asks to use the Cyber Verification Program.** Send the customer a link to the Verification Portal. The same response fits an end customer who wants to use another Anthropic program through the platform.

**An end customer's details change.** Treat this as user profile management and pass it to whoever maintains the profiles.

**Anthropic restricts or bans one of the platform's user profiles.** This is also a profile management event, so route it to the same owner.

**An end customer asks about zero data retention (ZDR).** Offering ZDR to end customers in promptable offerings on certain models begins with the platform accepting terms that cover their traffic. The platform then checks which end customers are eligible and splits its traffic into workspaces. Before running an eligibility check, find out whether Anthropic has told the platform that its end customers apply to Anthropic for ZDR. In that case, the customer applies to Anthropic and staff don't check eligibility.

**An end customer asks about Enterprise Frontier Safeguards (EFS).** A platform can offer EFS to its end customers, and doing so involves accepting the EFS terms. Confirm that the platform has accepted them.